**Code review asked me where I opt in to the beta**

*My pull request adds Claude Managed Agents calls to our Rust service. The reviewer says it's a beta feature and can't find any header being set. Did I forget a step?*

Nothing is missing. The Rust SDK places the Managed Agents methods under `client.beta()`, and those methods attach their beta header on their own. A call like this one is complete as written:

```rust
let agent_id = client.beta().agents().create(params).await?.id;
```

The same holds for the other Managed Agents resources reached through `client.beta()`, such as `client.beta().environments()`, `client.beta().sessions()` and `client.beta().vaults()`. You can tell your reviewer that calling through `client.beta()` takes care of the header, with no manual header code needed.